Two apps share one Claude organization at a public library consortium: a catalog assistant and a homework helper, each with a workspace of its own. The developer suspects that one key works in both and has been testing the theory by pasting it into each app.

No such experiment is needed. Each key that the Claude Platform Admin API returns has a `scope` field stating where the key can work. A key tied to a single workspace looks like this:

```json
{"type": "workspace", "workspace_id": "wrkspc_..."}
```

A key scoped to the organization, which can work in several workspaces, looks like this:

```json
{"type": "organization"}
```

She calls `client.organization.api_keys.list(limit=10)` in the Python SDK and reads `scope` on each result. She must leave `workspace_id` out of that call, because organization-scoped keys are never returned under a `workspace_id` filter.